**Q: Why does the Claude Console make us tick a PHI checkbox when turning on EFS, when a friend at another company says he never saw one?**

The checkbox appears for only some organizations. On Claude Models on Google Cloud (Anthropic managed), it applies when an organization already has access to Enterprise Frontier Safeguards (EFS, beta) and holds both a Legacy Zero Data Retention (ZDR) arrangement and a Business Associate Agreement (BAA) with Anthropic.

In that situation the box about protected health information (PHI) is required, and it comes back each time you turn on EFS for a workspace, not just the first time. Note that EFS is not covered under your BAA, so don't send PHI to a workspace that uses it.